Two versions of a grant-finding assistant on Claude Opus 5.5 send "skip programs whose deadline has passed" once per question. In the version whose tools run server-side the note stays in effect; in the version whose tools run in the app, it is gone after the first lookup.

Both send a turn-scoped system message (`clear_at: "next_user_message"`, beta header `mid-conversation-system-clear-at-2026-08-21`). Only a later `user` message clears it, never an assistant turn. A server-side tool loop adds no user message, and neither does continuing a turn paused with `pause_turn`, so the note keeps rendering. In a client-side loop, the app returns `tool_result` blocks in a user message, and that clears the note.

The client-side version should append a fresh copy after each `tool_result` message and leave older copies in place. Claude Sonnet 5.5 might ignore a reminder that follows every tool result, so on that model reminders should be sent less often.